A support supervisor at an airline asks for a custom desktop panel on top of Zoom Contact Center. From it she wants to send commands on an agent's behalf, see which devices an agent has, and control the recording of a conversation. The developer needs the matching permissions.

He opens `skills/oauth/references/granular-scopes.md` in the Zoom plugin, a partner-built plugin in Anthropic's knowledge-work-plugins repository that pairs Zoom API endpoints with granular OAuth scopes, the permission strings they require. The Call Control group has three endpoints, each with its own resource and action:

- Command control of a user: `contact_center:write:user_control:admin`
- List user's devices: `contact_center:read:user_device:admin`
- Control an engagement's recording: `contact_center:update:engagement_recording_control:admin`

No one scope spans the group, so a panel offering all three features requests all three strings.